**What are Agent Skills?**

Agent Skills are modular capability packages for AI agents. Anthropic's guide "Building effective AI agents" describes them as a structured way to equip agents with specialized knowledge, workflows and tool integrations beyond their base capabilities. The contrast it draws is with prompts: rather than encoding all domain expertise directly in a prompt, you package that expertise as Skills, which the agent can draw on when needed. Extending capabilities with Agent Skills is one of the agent design best practices that the guide lists.